**Error handling in a Python `@tool` handler that uses `httpx`**

`fetch_data`, a custom tool for the Python Claude Agent SDK, handles two kinds of failure. A non-200 status is detected on the response and returned as an `API error` message. A network error or invalid JSON falls to the surrounding `try/except`. Each branch sets `"is_error": True` to mark the call as failed.

```python
import json
import httpx
from typing import Any
from claude_agent_sdk import tool


@tool("fetch_data", "Fetch data from an API", {"endpoint": str})
async def fetch_data(args: dict[str, Any]) -> dict[str, Any]:
    try:
        async with httpx.AsyncClient() as client:
            response = await client.get(args["endpoint"])
            if response.status_code != 200:
                return {
                    "content": [
                        {
                            "type": "text",
                            "text": f"API error: {response.status_code} {response.reason_phrase}",
                        }
                    ],
                    "is_error": True,
                }
            data = response.json()
            return {"content": [{"type": "text", "text": json.dumps(data, indent=2)}]}
    except Exception as e:
        return {
            "content": [{"type": "text", "text": f"Failed to fetch data: {str(e)}"}],
            "is_error": True,
        }
```